The environment key, the ID of the environment being served and the API base URL cannot be passed as flags to the Claude Managed Agents dispatcher for Kubernetes. All three are mandatory and come from the environment, which is one Kubernetes Secret, as `ANTHROPIC_ENVIRONMENT_KEY`, `ANTHROPIC_ENVIRONMENT_ID` and `ANTHROPIC_BASE_URL`. The URL is required even when it is `https://api.anthropic.com`, and a custom API base URL is also allowed. Other `cma-dispatcher` settings can be given either way, since each configuration flag defaults to its same-named `CMA_DISPATCHER_*` variable.